**Q: I send `subkind: "scheduled-trigger"` from my TypeScript Agent SDK app, but Claude Code seems to ignore it. My `fireReason: "Nightly-Run"` disappears too. Why?**

Check the process environment first. Claude Code ignores a scheduled-run declaration when the process was started without `CLAUDE_CODE_HOST_SCHEDULED_RUN`, which you set to `1` in `env`. It also ignores the declaration when the environment carries `CLAUDECODE` or `CLAUDE_CODE_CHILD_SESSION`.

The `fireReason` on your `task-notification` origin has a separate problem. Claude Code keeps the value only when it is 1 to 32 lowercase letters or underscores. `"Nightly-Run"` fails because of its capitals and hyphen, while `"nightly_run"` fits the rule. Declaring a scheduled run requires TypeScript Agent SDK v0.3.280 or later.